**Blocking other accounts in Claude Desktop from the first sign-in**

On a computer where no member has signed in yet, the Enterprise plan's beta setting "Limit Claude Desktop to allowed organizations (shadow IT)" blocks nothing, since it depends on that first sign-in. When the setting allows several organizations, each of them must carry an identical list. To shut out personal accounts and other organizations in Claude Desktop before any sign-in happens, an administrator uses a mobile device management (MDM) tool to deploy the policy key `forceLoginOrgUUID`.